**Got a 412 with `heartbeat_precondition_failed` from the Claude API. What happened?**

That error comes from the beta Record Heartbeat endpoint (`POST /v1/environments/{environment_id}/work/{work_id}/heartbeat`), which maintains the lease on a work item in a self-hosted sandbox environment. It means the `expected_last_heartbeat` query parameter you sent doesn't match the heartbeat stored for the work item, so another worker may be holding the lease.

The code appears in the response body at `error.details.error_code`, alongside HTTP status 412. Recall that `expected_last_heartbeat` should be `NO_HEARTBEAT` when claiming an unclaimed lease and the server's previous `last_heartbeat`, unchanged, afterwards. Besides this error, the endpoint can return the API's general HTTP errors.